**Did the timer start this one?**

Ingrid manages a weekly digest agent for a nonprofit's fundraising team, running on Claude Managed Agents. An execution turned up that she does not recognize. She wants to see whether it came from the schedule and what time it was scheduled for.

The Claude API's beta Get Deployment Run endpoint, `GET /v1/deployment_runs/{deployment_run_id}`, returns the deployment run, which is the record of a single deployment execution. The field to read is `trigger_context`. In the example response, its `type` is `"schedule"` and it carries a `scheduled_at` timestamp:

```json
"trigger_context": {
  "scheduled_at": "2019-12-27T18:11:19.117Z",
  "type": "schedule"
}
```

Ingrid sends the request with `anthropic-beta: managed-agents-2026-04-01`, checks `trigger_context.type`, and compares `scheduled_at` with her calendar. The run's own `created_at` timestamp is a separate field at the top level of the response.